**Shrinking a long conversation's history on the server**

As a Claude API conversation grows, older content adds to what the model must read. That content can be removed server-side, with two consequences to plan for. First, the prompt cache restarts from the point of every removal, so each one should drop enough material to justify the restart. Second, the model may lose details it needs, which makes recall something to test on an eval. The feature that performs this clearing is context editing.